**On Kubernetes I only get the last 20 lines from each self-hosted Claude Managed Agents server, and the error I need is older. How do I see everything, plus the migration output?**

Replace `--tail=20` with `--tail=-1` to search the whole server log. For the migration log, which covers the schema change that runs before the servers start, first store the server Deployment's name:

```bash
server=$(kubectl -n cma-server get deployment -l anthropic.com/role=server -o jsonpath='{.items[*].metadata.name}')
echo "$server"
```

If nothing prints, check that `kubectl` points to the right cluster. Stay in that terminal and run:

```bash
kubectl -n cma-server logs job/$server-migrate
kubectl -n cma-server logs -l anthropic.com/role=server --prefix --tail=-1
```

Switch back to `--tail=20` when the end of each server's log is enough.